**The `tool_result` content block**

A `tool_result` block delivers a tool's output back to Claude through the Claude API. In the Python Claude Cookbook recipe "Using a calculator tool with Claude" (April 3, 2024), it sits in the content list of a message whose role is `user`. Its `tool_use_id` holds the `id` of the `tool_use` block in which Claude requested the call, and its `content` holds the calculator's output.

```python
{
    "role": "user",
    "content": [
        {
            "type": "tool_result",
            "tool_use_id": tool_use.id,
            "content": tool_result,
        }
    ],
}
```